The backup and archival carveout is an exception in an NDA's destruction/return clause for standard backup and archival retention systems. The nda-review skill in Anthropic's commercial-legal plugin (claude-for-legal repository) tells Claude to check whether that exception is present. According to the skill, some teams require the carveout and will push to add it, while others accept an NDA without it. Claude therefore applies the team's position from the plugin's CLAUDE.md playbook and asks if the playbook doesn't address the point.